Three people on a game studio's tools team use Claude Code in different ways. One works in interactive sessions, another starts it with the `-p` flag, and the team lead uses Remote Control. The lead wants to know whether all three can tell Claude what "finished" means and have it keep working, or whether that is limited to one way of running the tool.

All three can. Claude Code's `/goal` command works in interactive sessions, with `-p`, and over Remote Control. The command accepts a completion condition, a statement such as all tests passing, and Claude keeps looping across turns until that statement is true.

Nobody on the team has to change how they reach Claude Code in order to set a goal. An example of the command is:

```
/goal the tests pass
```